**New to Claude Code skills. My folder is called `deploy-staging`, but I'd like to type something shorter. Do I need to rename the folder?**

You can leave the folder alone. For a personal skill (under `~/.claude/skills/`) or a project skill (under `.claude/skills/`), the `name` field in the `SKILL.md` frontmatter sets the command that the `/` menu shows and that you type. Add this line to the frontmatter of `.claude/skills/deploy-staging/SKILL.md`:

```yaml
name: deploy
```

The skill is now `/deploy`. With no `name`, it would be `/deploy-staging`, taken from the directory. The directory name also invokes the skill after you set `name`, so `/deploy-staging` keeps working. One exception: `name` doesn't set the command if another command already uses that name.